The `datahub-enrich` skill belongs to the DataHub Skills plugin in the Claude marketplace and is meant for cases where a user wants to add or update metadata in DataHub. The kinds of metadata it handles include descriptions, tags, glossary terms, ownership, deprecation, domains, data products, structured properties and documents. It covers both creating new metadata of these kinds and changing what already exists.